`additionalMarketplaces`, the alias of `extraKnownMarketplaces` on Claude Code v2.1.232 or later, loses to the canonical key when both appear in one settings file: Claude Code uses the canonical value and ignores the alias. The same holds for `allowedMarketplaces` beside `strictKnownMarketplaces`. The alias spelling may not last, either, since Claude Code may rewrite `additionalMarketplaces` to `extraKnownMarketplaces` when it updates the file.